**If I switch off network access for my Claude Code cloud environment, nothing can leave the VM, right?**

Not quite. In Anthropic-hosted environments, network access from a cloud session's VM is limited by default, and you can disable it. Disabling it doesn't seal the VM completely, though: Claude Code can still communicate with the Anthropic API, and that channel may allow data to exit the VM.

These controls belong to the cloud environment, the saved configuration that sets network access, environment variables, and setup scripts. They apply to Anthropic-hosted environments. In a self-hosted environment, network egress is your own deployment's responsibility.